A coding agent on Claude Managed Agents may need a repository available in its sandbox and a way to work with pull requests. The first need is met by mounting the repository in the sandbox, and the second by the GitHub MCP server. Managed Agents groups these two capabilities for a session under the feature name GitHub access.